An on-call engineer for a hotel-booking chat assistant opens the logs and finds hundreds of lines that read only "Claude call failed". The service is written in Go, and nothing in those lines says which status came back or identifies the request.

Both details are on the error already. The Claude API Go SDK returns `*anthropic.Error` for any non-2xx response, and it exposes `StatusCode`, the HTTP status, and `RequestID`, the identifier of the request. After unwrapping with `errors.As`, the handler can read them for any API error, including ones it has no special case for:

```go
_, err := client.Messages.New(ctx, params)
if err != nil {
    var apierr *anthropic.Error
    if errors.As(err, &apierr) {
        log.Println(apierr.StatusCode, apierr.RequestID)
    }
}
```

With that line, each logged API error carries `apierr.StatusCode` and `apierr.RequestID`.